**Q: Did Commonwealth Bank's technology chief talk only about Claude's capabilities, or did safety come into it?**

He cited both. Rodrigo Castillo, Chief Technology Officer of Commonwealth Bank of Australia, said that Claude's advanced capabilities, combined with Anthropic's commitment to safety, are central to the bank's purpose of harnessing AI responsibly. On the relationship as a whole, he said: "Our strategic partnership with Anthropic is foundational to our success and our strategy to become a global leader in AI innovation in banking." Castillo's remarks are quoted in Anthropic's guide "Claude for the financial industry," among its examples of financial firms adopting Claude.